**When does `handle_item()` return, and how is it different from `run()`?**

Both are methods of `EnvironmentWorker`, the SDK worker for self-hosted Claude Managed Agents (beta). `handle_item()` (TypeScript `handleItem()`, Go `HandleItem()`) serves one work item that `ant beta:worker poll --on-work` or your own poller has already claimed, and it returns when the worker finishes with that item's session. `run()` (Go `Run()`) keeps going indefinitely and picks up sessions as they arrive.

`handle_item()` accepts `work_id`, `session_id`, `environment_id`, and `work_secret`. TypeScript names them `workId`, `sessionId`, `environmentId`, and `workSecret`, and Go names them `WorkID`, `SessionID`, `EnvironmentID`, and `WorkSecret`. Any that you omit is read from the matching `ANTHROPIC_*` environment variable. The poller does not set `ANTHROPIC_WORK_SECRET`, so supplying that one is up to you.